**Q: For the "download began" event, I planned to send the link's original href. And cancellations need no event, I think? Checking before I ship.**

Both need changing. In the browser use tool (`browser_toolset_20260801`), download events go in the `state_changes` array of the `browser_state` block.

`download_started` has two fields, `download_id` and `url`, and belongs on the result of the call during which the download began. The `url` is where the file is finally served from once redirects are followed, which may differ from the link.

`download_failed` covers cancellations as well as failures. It takes `download_id`, `url` and an optional `error` holding the reason when the browser supplies one.

```json
{
  "type": "download_started",
  "download_id": "dl-1",
  "url": "https://example.com/pricing/price-list.csv"
}
```